In a warehouse app written in Go, Claude can call a tool that cancels shipments. The developer notices a cancellation request he wants to stop, so he edits the request settings mid-loop and expects the pending cancellation to disappear. It goes through.

He is using `BetaToolRunner`, the beta automatic tool loop in the `toolrunner` package of the Anthropic Go SDK for the Claude API, and the settings he edited are `runner.Params`. A change to `runner.Params` takes effect only on later requests. The call Claude has already made is unaffected, because the runner always runs the tools that were called and appends their results.

To stop a specific cancellation, he should move the check into the handler function of the cancellation tool, ahead of the code that cancels. Returning an error there prevents the work and sends Claude a `tool_result` marked `is_error: true`.